**Step by step: what the `notebook-review` command asks Claude to do**

The file `.claude/commands/notebook-review.md` in Anthropic's anthropics/claude-cookbooks repository on GitHub defines a command whose description is "Comprehensive review of Jupyter notebooks and Python scripts". Its instructions to Claude can be followed as four steps.

1. **Take the file list from the prompt.** Claude is told to review only the files that the prompt lists explicitly. If the prompt names one notebook and one script, those two files are the whole job, because the command says not to search for or review additional files.

2. **Review with the named skill.** The specified Jupyter notebooks and Python scripts are to be reviewed using the Notebook review skill.

3. **Write a clear summary in three categories.** Each category has its own marker:
   - ✅ What looks good
   - ⚠️ Suggestions for improvement
   - ❌ Critical issues that must be fixed

4. **Post the review on the pull request.** The finished review is to go up as a comment on the pull request, using this command, where `$PR_NUMBER` stands for the pull request's number and the `--body` value holds the review text:

```
gh pr comment $PR_NUMBER --body "your review"
```

Two of these instructions carry the label **IMPORTANT** in the file. One is the limit on which files Claude reviews, which opens the instructions, and the other is the requirement to post the review as a pull request comment, which closes them.